Jobs in a game studio's automated playtesting pipeline occasionally get picked up and then go nowhere. Nothing appears to be waiting, yet a tester's run never starts, and the developer needs an alarm for this case.

The queue statistics of self-hosted Claude Managed Agents (beta), from `GET /v1/environments/{environment_id}/work/stats`, include a field called `pending` (`Pending` in C# and Go). It counts work items that a worker, the process handling sessions on the studio's hosts, has claimed but not yet acknowledged. Because the worker helpers acknowledge each item before processing it, `pending` stays near zero in normal operation. A value that stays above zero points to a worker that stalled between claiming and acknowledging. The alarm should therefore fire on a sustained non-zero `pending`. The `depth` field wouldn't show these items, since it counts items still waiting to be claimed.